"Copy as image," "Download as SVG" and "Download as HTML" are the options for saving an inline visual, a diagram, chart or tool that Claude draws within a chat answer. They appear in the corner when the user hovers over the visual. "Copy as image" takes a snapshot for notes or slides and is the usual choice. The two download options provide the source code. Inline visuals work on claude.ai web and in the Claude desktop apps, on all plans while in beta, not yet on mobile.